When several people travel together, each may want a say in the plan and a way to follow revisions. Polls, checklists and an itinerary that the whole group shares are the features offered for this purpose in Tineo. Tineo is a trip-planning service listed in the Claude marketplace, where it is presented as a place to organize and share plans with friends.